An operations administrator, Gideon, keeps a dashboard of tokens sent to the Claude API. After a developer changed how a long handbook is submitted, the input count for that request collapsed to a handful, and Gideon fears the handbook was dropped.

The change was prompt caching, and cached tokens appear in a separate usage field. The Claude Cookbook tutorial (August 14, 2024, `claude-sonnet-4-5`) showed the same effect with a novel. Its non-cached call reported 187,363 `input_tokens`. The call that created the cache, using `"cache_control": {"type": "ephemeral"}`, reported just 16 `input_tokens` plus 187,347 `cache_creation_input_tokens`, which add up to the same 187,363. His Python logging should record both fields:

```python
print(response.usage.input_tokens)
print(getattr(response.usage, "cache_creation_input_tokens", 0))
```

On the tutorial's later cache hit, `input_tokens` was again 16 and the 187,347 tokens appeared under `cache_read_input_tokens`, so that field belongs on the dashboard too.